Engineering is a Claude marketplace plugin whose listed uses include incident response. To show this use, the listing offers the prompt "Write a post-mortem for yesterday's database outage with root cause analysis". A post-mortem is a written review of an incident after it has happened, and root cause analysis is the part that identifies the underlying reason for the failure.